**`programs.efs.status` on a user profile**

`programs.efs.status` shows whether Anthropic has approved an end customer's user profile for Enterprise Frontier Safeguards (EFS). In C# and Go it is written `Programs.Efs.Status`. A platform onboarding a customer on Amazon Bedrock retrieves the newly created profile and continues only when the value is `active`. With the Anthropic Python SDK, the retrieval looks like this:

```python
client = anthropic.Anthropic()

profile_id = "uprof_011CZkZCu8hGbp5mYRQgUmz9"
profile = client.user_profiles.retrieve(profile_id)

print(profile.programs)
```